**PagerDuty, Slack and GitHub connectors for an on-call handoff**

Three connectors feed an on-call handoff brief in Claude Cowork:

- **PagerDuty** pulls every page from your shift, along with its ack time, its resolution and the alert that fired.
- **Slack** reads the incident channels and #support-escalations to find what customer support raised during the week.
- **GitHub**, which is optional, lists every production deploy that shipped during your shift, with the change summary.

All three are set up under **Customize → Connectors** in Cowork.